**TS SDK: how do I register a new federation issuer, and how do I see all of them?**

Both operations sit on the beta resource `client.beta.organization.federation.issuers` in the Anthropic TypeScript SDK, and both use the same collection URL, `/v1/organizations/federation_issuers`.

To add one, call `create({ ...params })`. It sends a POST to that path and gives back a `BetaFederationIssuer`. To enumerate them, call `list({ ...params })`. It sends a GET to the same path and gives back a `BetaFederationIssuersPageCursor`, which is a page type and not a single issuer.

```ts
const issuer = await client.beta.organization.federation.issuers.create({ ...createParams });
// BetaFederationIssuer

const page = await client.beta.organization.federation.issuers.list({ ...listParams });
// BetaFederationIssuersPageCursor
```

Here `createParams` and `listParams` stand for your own request parameters. Neither call takes an issuer ID as a positional argument.